December 10, 2026 matters if a personal GitHub account owns the plugin marketplace you sync to a Team or Enterprise organization on claude.ai. For such a marketplace added on or after that date, a private plugin source on github.com has to be in the marketplace repository itself. Otherwise, having the same owner as the marketplace repository is what lets a github.com source be private. These are the conditions that organization sync sets for private github.com plugin sources.